`event.type` is what a TypeScript stream handler for Claude Managed Agents (beta) switches on. Six types make up a typical handler:

- `agent.message`: print `block.text` for every `text` block in `event.content`.
- `agent.custom_tool_use`: has `event.name`, `event.input` and `evaluated_permission`, which determines whether the tool gets run.
- `agent.tool_use` and `agent.mcp_tool_use`: can be paused awaiting a decision.
- `session.status_idle` and `session.status_terminated`: status events used to decide when to stop.

```typescript
case "agent.message":
  for (const block of event.content) {
    if (block.type === "text") process.stdout.write(block.text);
  }
  break;
```